Boris leads a team whose code-review bot opens every Claude request with the same many-page set of standing instructions. He wants that setup text processed once and reused while each pull request's diff changes.

Prompt caching on the system prompt does this. In Python, he writes the system prompt as a list holding a text block and puts the cache breakpoint, `cache_control`, on that block:

```python
system = [
  {
    "type": "text",
    "text": "You are a senior software...",
    "cache_control": {"type": "ephemeral"}
  }
]
```

The first request writes the work to the cache, and follow-up requests read it, provided everything up to and including the breakpoint is identical. Since tools are placed before the system prompt, any tool definitions must stay unchanged too. The cached content has to meet the model's minimum, 4,096 tokens for Claude Haiku 4.5.